# Questions about `exhausted` errors and open scripts in Managed Agents

These answers apply to Claude Managed Agents sessions with async tools, a setup in which the agent starts scripts and the scripts call tools. Managed Agents is in beta under the header `managed-agents-2026-04-01`.

**How do I recognize an `exhausted` error?**
Look for a `session.error` event and check that its `retry_status` has the type `exhausted`. The field is spelled `retryStatus` in Java and PHP and `RetryStatus` in C# and Go.

**Is every such error a stop?**
No. Some of them end the scripts and aren't stops.

**What are the errors for the tool use and compaction limits?**
They are `tool_use_limit_reached_error` and `compaction_limit_reached_error`. On the primary thread, scripts can still run new calls after either one. The same is true after a `billing_error` or another `exhausted` error from a model request.

**Does a message cancel scripts after those stops?**
On the primary thread it leaves them open, and the agent can read it before they end.

**Why was a call denied after a `billing_error`?**
The `auto` permission policy can deny a call because of that error, even though new calls can generally run.

**What if I leave the session alone?**
After any stop but the budget, the server can still pause scripts when the agent has a lot of unread output. If no call waits on you, the primary thread remains `running` until it gets a message or an interrupt. When a few hours pass without either, the server emits a `session.error` event and the thread goes idle with `retries_exhausted`.

**Are paused scripts always left waiting?**
On a subagent's thread, the server ends them. It also ends them on the primary thread when the stop was an `exhausted` error from outside a model request, which is the stop at which a message ends scripts.